**Pair diff and replay probe divide the measuring**

The pair diff and the replay probe both assess preserved-thinking fixes on Claude API models such as Claude Mythos 5.1 and Sonnet 5.5+, where editing sent history invalidates later `thinking` blocks. The pair diff is `prefix_diff.py` output for the first-break pair, the two requests where a conversation first broke. It rules on an individual fix, which passes when its attribution line (the printed description of that edit) is gone. The probe replays conversations for the end-to-end result, and running it pays off only after every line on that pair is cleared.